**Error Responses (plugin-dev, mcp-integration)**

"Error Responses" is the pattern for failed Model Context Protocol (MCP) tool calls in the tool-usage guide of the mcp-integration skill, which belongs to Anthropic's plugin-dev toolkit for Claude Code. It advises a plugin command to identify the kind of error, explain it helpfully and propose a fix, while keeping internal error details away from the user.

```markdown
Steps:
1. Call MCP tool
2. On error:
   - Check error type (auth, rate limit, validation, etc.)
   - Provide helpful error message
   - Suggest remediation steps
   - Don't expose internal error details to user
```